A $5,000 monthly cap, where the currency's minor unit is the cent, is sent to the Spend Limits API as the string `"500000"`. To attach it to a specific Claude Enterprise member from Python, describe the member as `{"type": "user", "user_id": ...}` and pass that as `scope` to `client.beta.organization.spend_limits.set`. Reading `id` and `amount` from the response shows which spend limit was written and at what value.

```python
client = anthropic.Anthropic()

result = client.beta.organization.spend_limits.set(
    scope={"type": "user", "user_id": "user_01AbCdEfGh"},
    amount="500000",
    period="monthly",
)
print(result.id, result.amount)
```